A policy manager at a commercial insurer finds that her organization's rules for holding or approving requests differ from the defaults of the review workflow her team is testing. She needs to know where those rules live.

In the `prior-auth-review-skill` from Anthropic's anthropics/healthcare repository, a payer organization customizes the decision logic by editing `references/rubric.md`. That file contains the complete decision policy matrix, which sorts checks into STRICT and LENIENT enforcement. It also holds the detailed decision logic flow with pseudocode, the override authority rules, and customization examples for three setups: lenient mode, strict compliance mode and auto-approval mode.

She can start from whichever example is closest to her organization's practice. The README states that recommendations remain drafts and that the payer is fully responsible for final prior authorization decisions.